A prefix of 1,000 tokens carrying a `cache_control` breakpoint clears the prompt caching threshold on six of the seven Fable and Mythos models. Those six start storing prefixes at 512 tokens: Claude Fable 5.2, Claude Fable 5.1, Claude Fable 5, Claude Mythos 5.2, Claude Mythos 5.1 and Claude Mythos 5. The prompt caching docs are the place to confirm that number before relying on it. The seventh model needs four times as much, 2048 tokens, and leaves this prefix uncached. That model is Mythos Preview.